**I'm building a review screen for shell commands in Claude Managed Agents. Since the agent is blocked until I confirm, the shell can't change in the meantime, correct?**

With async tools on, that premise doesn't hold. In a Claude Managed Agents (beta) session with async tools, a call that waits on you doesn't stop the agent's other work, and you should expect the shell's state to change while a `bash` call waits for confirmation.

The mechanics are simple: when a call's `evaluated_permission` is `ask`, you review it and send a `user.tool_confirmation` event with your decision. That approval holds one call. Your screen shouldn't suggest to reviewers that the shell is still as it was when the agent made the call.